**Briefing: an assumption with no timeline**

**Context.** Anthropic's bio-research plugin includes a scientific-problem-selection skill whose second reference, Risk Assessment and Assumption Analysis, uses a proposed bacterial therapy for chronic kidney disease as a teaching case. Assumptions are rated on a scale where 1 means very likely and 5 means very unlikely.

**The risk.** The project depends on one high-risk assumption: "Key uremic toxins leading to effects can be determined." It is rated 4, and the time needed to test it is unknown. The skill calls this a problem because the assumption is critical and there is no clear path to resolving it.

**The response.** Three mitigations are applied:

1. The work centers on IS and PCS, the known lead toxins, and gives up the search for new ones.
2. A second track runs alongside and tests multiple toxin candidates.
3. The study is designed so that finding out which toxin matters counts as the outcome, which gives the project several ways to succeed.

**The aim.** Eliminating risk is not the goal. Under its principle "No Risk, No Interest," the skill aims for risk that is understood, quantified and manageable. It also holds that a scientist who acknowledges risk when presenting an idea makes a more convincing case, not a weaker one.

**Why spend the time.** In the skill's view, risk analysis is the most valuable investment a scientist can make. A well-understood risk profile lets a researcher proceed with confidence or pivot with clarity, and the skill counts both as valuable outcomes. The analysis also helps avoid years of work on a project whose obstacles cannot be overcome.